"I can manage API keys, so why can't I make the one our audit script needs?" asks a backend developer at an online pharmacy-inventory startup. He holds the `developer` role in the company's Claude Console organization.

What the script needs is a Console Admin API key, one of the credentials accepted by the Admin API, which is Claude Platform's interface for managing members, workspaces, invites, and API keys. Only organization members with the admin role can provision this kind of key, so he has to ask an admin. He can recognize the result by its prefix, `sk-ant-admin...`.

The script may send the key in either the `x-api-key` header or the `authorization: Bearer` header. The key has limits: service-account, federation-issuer, and federation-rule endpoints accept only an `org:admin` access token, and by default so do sensitive actions in a Claude Console organization, such as inviting a member.